**The profile my Claude agent uses is still logged in to my email from earlier testing. The task never visits email, so can I leave it?**

Sign out, or better, start from a fresh profile. In the beta browser toolset of the Claude Python and TypeScript SDKs, the browser profile must not be signed in to any account whose data or actions you wouldn't hand to Claude.

The reason is `javascript_exec`, the member that runs script in a page. It runs with the page's own authority: its cookies, its storage, and its signed-in sessions. The test for any login is whether you'd give Claude that account's data and actions, regardless of whether the task plans to open it. Note that `javascript_exec` is off by default, and enabling it without a `confirm` callable raises a configuration error.